How should a team cache instructions that its support bot sends to the Claude API every two minutes? Because the gap between uses stays under 5 minutes, the cached prefix is refreshed again and again at no extra charge. Paying the additional cost of `"ttl": "1h"` is unnecessary at that cadence. The team should keep the 5-minute cache, the default lifetime in Claude prompt caching, which is the recommended choice for any prompt used regularly and more often than every 5 minutes.